Someone who wants to add both web search and a search of code documentation to Claude can find that pairing in the Claude marketplace on claude.com. The entry tagged "Web Search + Code Docs Search" offers an "Add to Claude" link that opens in a new tab. That entry is the Exa connector.